**Claude pauses at a "prove you are human" screen**

While Claude gathers hall prices for a school fundraiser, a booking site throws up a picture puzzle. Priya, the parent volunteer who started the task, notices that work has paused on a question for her.

This is intended. In the built-in browser of Claude Desktop, Claude is designed to ask before attempting a CAPTCHA or any other human check. Priya has three choices:

- **Let Claude try** grants permission for an attempt. Some sites and tasks don't offer it, and on Team and Enterprise plans an owner must allow it first.
- **Go to the page** lets her solve the check herself, after which she tells Claude she has finished.
- **Dismiss** has Claude leave the check alone.

Whichever she picks, Priya is responsible for following the site's terms, including limits on automated access.